Anthropic's forward deployed engineering (FDE) agent playbook asks owners to keep an agent and its SOP (standard operating procedure) in step, in both directions. When a procedure changes, the agent's instructions should be updated at the same time, so the agent is not working from old and new guidance side by side. In reverse, each decision that subject matter experts (SMEs) make during the build goes back into the SOP. The enterprise ends up with sharper procedures for its people as well as for its agent.